**`pptx`, `docx`, `xlsx`, `pdf`: what each does with its file type**

Each of these pre-built Agent Skills from Anthropic handles its format in the Claude API with its own pair of actions, or in one case a single action:

- `pptx` creates and edits PowerPoint presentations.
- `docx` creates and edits Word documents.
- `xlsx` creates and analyzes Excel spreadsheets.
- `pdf` generates PDF documents.

Editing is described for the PowerPoint and Word Skills, analysis for the Excel Skill, and generation for the PDF Skill.